**A working example of adding a rule mid-conversation**

*I'm new to the Claude API and building a code review bot in C#. After the first review, I want to tell it to start including type annotations. What does the second request look like?*

Use a mid-conversation system message. With the Claude C# SDK, take the `List<MessageParam>` that already holds the first user message and Claude's reply, add the new user message, then add a `SystemMessageParam`:

```csharp
messages.Add(new UserMessageParam { Content = "Now review the calling code." });
messages.Add(new SystemMessageParam { Content = "From now on, include type annotations." });

var second = await client.Messages.Create(new MessageCreateParams
{
    Model = "claude-opus-5-6", MaxTokens = 1024, System = "You are a code reviewer.", Messages = messages,
});
```

`System = "You are a code reviewer."` is the same string the first request sent. Only the message list has grown.